A 600-second token lifetime, the `workspace:developer` OAuth scope and a service account target: those are the terms a main-branch GitHub Actions run gets under the following Workload Identity Federation configuration for the Claude API. To qualify, the run's identity token is matched on three conditions, namely the `main` subject prefix, the audience `https://api.anthropic.com` and `repository_owner` set to `your-org`.

```json
{"name": "gha-main", "issuer_id": "fdis_...", "match": {"subject_prefix": "repo:your-org/your-repo:ref:refs/heads/main", "audience": "https://api.anthropic.com", "claims": {"repository_owner": "your-org"}}, "target": {"type": "service_account", "service_account_id": "svac_..."}, "workspace_id": "wrkspc_...", "oauth_scope": "workspace:developer", "token_lifetime_seconds": 600}
```

This object is a federation rule, named `gha-main` in the example.